A colleague inherits the tuning of a Claude-powered job-description writer midway through, while the original developer is on vacation. She needs to learn quickly where the work stands, what "quality" is supposed to mean, and what has happened so far.

If the work follows the eval hill-climbing layout (the on-disk record of a run, change and rerun loop), three files at the top of `.claude/hillclimb/<flow>/` cover those needs:

- `_state.json` holds the loop state and the report config.
- `metrics.md` is a free-text markdown rubric explaining what each metric means, and the full viewer renders it.
- `narrative.md` is a model-authored running executive summary, rewritten after every round.

Since `narrative.md` is refreshed each round, it is her fastest way in, and `metrics.md` explains the scores it mentions. The report generator reads this tree directly, so all three names must stay exact.